**Worked Example: Preparing for a Customer Conversation with D&B Hoovers in Claude**

Suppose an account executive has a meeting with a prospect and has added D&B Hoovers, a connector from the Claude marketplace, to Claude. Preparing for customer conversations is one of the connector's stated uses. The preparation can follow the three questions that its listing says Claude can help answer with D&B Hoovers data: who to engage, when to engage, and why now.

*Who.* The executive asks Claude to research the account, map its corporate hierarchy and identify decision makers. Company profiles, contacts and financials are all among the D&B data reachable within Claude.

*When.* Next comes an analysis of buying signals. The connector pairs its company and contact intelligence with buyer intent and website activity, and it gives access to website visitor intelligence. Its tool list includes BomboraIntentTool and VisitorIntelligenceTool.

*Why now.* The executive then has Claude check for business changes at the account. News and trigger events are available as data, and NewsAndTriggersTool appears among the tools.

*Background.* Finally, the executive asks for industry and competitor insights and for the technologies the prospect has in use, which adds the contextual business insights that the listing mentions. IndustryOverviewTool and TechnologiesInUseTool carry names that match these topics. ProximityTool and UCCFilingTool are also part of the connector's tool set, although this example does not call for them.